**`ANTHROPIC_AWS_BASE_URL`**

`ANTHROPIC_AWS_BASE_URL` sets the address to which Claude Code sends its requests for Claude Platform on AWS, the Anthropic-operated Claude API with AWS authentication. Pointing it at a corporate proxy or LLM gateway routes the traffic through that service. The workspace and authentication headers stay the same, so any gateway that forwards them unchanged works. Set it together with the provider switch and your workspace ID:

```bash
export CLAUDE_CODE_USE_ANTHROPIC_AWS=1
export ANTHROPIC_AWS_WORKSPACE_ID=wrkspc_01ABCDEFGHIJKLMN
export ANTHROPIC_AWS_BASE_URL=https://anthropic-proxy.example.com
```